Batch jobs, model lookups, administrative scripts, compliance tooling and spend dashboards written against the Claude API each rely on an endpoint other than Messages. On Amazon Bedrock's `bedrock-runtime` endpoint, those calls have no supported counterpart from the Claude API set. The endpoints missing there are Message Batches, Models, Admin, Compliance, and Usage and Cost.